Before building an AI automation, a small business should look at the work it really has: the questions its customers ask and the patterns that keep coming back. Claude Academy's course AI Fluency for Small Businesses teaches that automation begins with this analysis of the real workload. The course's name for the step is Problem Awareness, and the lesson "Tying it all together" tells learners to start there.